Reports grouped by project tag in Claude Enterprise (beta) use the value that a claude.ai project had when the usage occurred. A project tag is a category and code pair on a project, such as `cost_code` and `CC-2075`. If Market analysis held `CC-2075` while some usage took place and was later switched to `CC-4410`, the earlier usage counts toward `CC-2075`, and usage after the switch counts toward `CC-4410`.